Priya runs operations for a logistics firm and wants Claude to pull shipment files from Google Cloud while her team chats with it in Slack. Her first idea is to download a service account key and hand it over.

Claude Tag offers a way that stores no key in Claude: a Google Cloud identity connection. Claude exchanges a short-lived identity token at a workload identity pool that Priya's company creates, then calls Google Cloud APIs with the result.

Once the pool, provider and IAM grants exist in Google Cloud, she opens the admin settings, finds **Claude Tag** in the sidebar, and goes to the **Federated agent access** page. In its **Cloud roles** section she clicks **Connect a Google Cloud identity**. Only an organization Owner, or an admin with full Claude Tag management permission, can do this, so Priya checks her role first.